**Exit code 1 in Claude Code hooks**

Exit code 1 does not block anything by default in Claude Code. A hook that exits 1 without printing valid JSON output produces a non-blocking error, which means the action that triggered the hook, such as a tool call, goes ahead. The exception is a hook whose failure blocks the action, for example one with its `onFailure` field set to `"block"`. A hook written to enforce a policy should use `exit 2`, the blocking exit code.